**Who is allowed to use the Mythos models on Amazon Bedrock?**

Only verified organizations. Claude Mythos 5.2 (`anthropic.claude-mythos-5-2`) and Claude Mythos 5.1 (`anthropic.claude-mythos-5-1`) are limited-availability models on Amazon Bedrock. They're open solely to organizations that have been verified through Anthropic's verification programs, and the Cyber Verification Program is one such program.

Knowing the model ID doesn't grant access, so settle verification before you build on either model. Once your organization is verified, you call them with an inference profile ID like other Claude models on the `bedrock-runtime` endpoint. Claude Mythos 5.2 takes the `global`, `us` and `eu` prefixes, and Claude Mythos 5.1 takes `global` and `us`.